**Which platforms give me the widest choice of models for async tools, and what's on that list?**

Four offerings tie for the widest choice, with the same 14 models: the Claude API, Claude Models on Google Cloud (Anthropic managed), Claude Models on Google Cloud (Google managed), and Microsoft Foundry (hosted on Anthropic). Async tools let Claude continue working on the Messages API while a slow custom tool runs. The shared list is:

- Claude Fable 5.2, 5.1 and 5
- Claude Mythos 5.2, 5.1 and 5
- Claude Opus 5.6, 5.5, 5 and 4.8
- Claude Sonnet 5.6, 5.5 and 5
- Claude Haiku 5.5

Amazon Bedrock, Amazon Bedrock (bedrock-runtime), Claude Platform on AWS, and Microsoft Foundry (hosted on Azure) each support a shorter list.